You can test a Claude Code plugin against an unversioned, in-progress copy of its dependency even if your manifest constrains that dependency:

```json
{ "name": "secrets-vault", "version": "~2.1.0" }
```

Claude Code skips the constraint check for a local copy, so that copy needs no `version` field in its `plugin.json`. From Claude Code v2.1.242 on, an entry that points to a specific marketplace is also matched by the local copy. Both behaviors apply to a dependency loaded with `--plugin-dir`.